**Q: Our managed settings point Claude Code at a Bedrock VPC endpoint. Will that keep working once the terminal uses our Enterprise Admin Console connection?**

Only if you copy the address into the console. When Claude Code in the terminal uses your console connection, that connection overrides a private provider address in the computer's managed settings, such as `ANTHROPIC_BEDROCK_BASE_URL`. If the provider's base URL field on the **Connection** page is empty, requests go to the provider's default address instead of your VPC endpoint.

Open the **Connection** page under **Organization settings > Desktop 3P** and enter the private address in your provider's base URL field, which is **Bedrock base URL** in your case. Claude Desktop and Claude Code then both send requests to that address.